**Review notes on a secrets plan for self-hosted Claude Managed Agents**

A pull request proposes which secrets each component receives in a self-hosted Claude Managed Agents deployment, where the team runs the server (`cma-server`), its database, and the sandboxes. Model calls go through the team's own model gateway.

| Component | Proposed secrets |
| --- | --- |
| Server | Gateway token |
| Workers | Environment key, gateway token |
| Reporting application | Server API key, gateway token |
| Admin CLI (`cma-server-admin`) | Environment key |

**Server: approved.** The gateway token is acting as the inference credential, which authenticates the server's model calls to the inference provider. A token accepted by your model gateway is one valid form of that credential. A Claude API key or a cloud provider's credential are other examples.

**Workers: drop the gateway token.** Workers are the programs that poll the server for work and run the agent's shell and file tools. Their credential is the environment key, which covers the work queue of a single environment and the sessions of that environment. The inference credential belongs to the server, and workers have no need for it. Keep in mind that the agent's `bash` tool is a real shell with the worker process's permissions and network access, and that the worker doesn't isolate it.

**Reporting application: drop the gateway token.** Applications reach the server through the SDK or the `ant` CLI, and the server API key authenticates those requests. Like workers, applications can do without the inference credential.

**Admin CLI: wrong key.** `cma-server-admin` creates environments and their environment keys, but the credential it holds is the server API key, the same one that your applications and the `ant` CLI hold.